Clearing a project's local Claude Code data can leave behind the transcripts of sessions in its git worktrees. Removing them takes a separate `claude purge <path>` run on each worktree, and the ownership check comes first: verify that the worktree is part of this project before purging it. Two messages from `claude purge` point to this cleanup. One names a location, `Transcripts stay for sessions in <path>`, and the other is the general `Transcripts may stay for any git worktrees`.